**Choosing between Research and enterprise search in Claude**

Members of a Claude for Work (Team or Enterprise) organization who want Claude to find information may be weighing two features. Research is Claude's feature for deep, multi-step investigation of a specific topic. Enterprise search is the dedicated "Ask Your Org" project for searching an organization's own knowledge sources.

| | Research | Enterprise search |
|---|---|---|
| Designed for | Deep, multi-step research on specific topics | Quick knowledge retrieval |
| What it searches | Web and internal data, extensively and automatically | Internal sources that you have connected |
| Speed | Takes longer and may use more messages | Faster responses for finding specific information |
| Best fit | Complex research projects | Everyday knowledge access |

Pick enterprise search when the answer is a specific piece of information held in your company's tools. "How do I submit an expense report?" is a question of that kind.

Pick Research when the question needs many steps, or when it calls for extensive web searches alongside internal data. Allow for a longer wait.

Usage is part of the choice. Queries in the enterprise search project count toward your plan's standard usage limits in the same way as other projects and conversations do. Because Research may use more messages, a routine lookup such as a vacation policy belongs in the search project.